An app built on the Zoom Windows Meeting SDK can learn about connection quality by asking for it at a chosen moment or by being told as updates arrive. Asking is what a method named `CheckQuality()` does, by querying the meeting service. Being told is the job of the real-time callback `onUserNetworkStatusChanged`, which the app overrides. The service-quality guide in the Zoom plugin for Claude puts the on-demand query and the callback together in one C++ example class, `QualityMonitor`.

```cpp
class QualityMonitor : public IMeetingServiceEvent {
public:
    void CheckQuality() { /* ... */ }

    void onUserNetworkStatusChanged(
        MeetingComponentType type,
        ConnectionQuality level,
        unsigned int userId,
        bool uplink
    ) override { /* ... */ }
};
```